A school district's budget officer has two kinds of requests. Some days she only wants a term explained. Other days she has several spreadsheets and needs them turned into a summary deck for the board. She worries that one assistant built for big jobs will be slow on the small ones.

In the unified Claude experience, which joined Claude chat and Claude Cowork for Claude Enterprise plans in October 2026, every conversation begins as a chat, and a simple question still gets a quick answer. The switch happens when a task needs to run code or work with files. At that point Claude continues the work in the cloud and returns the finished document, analysis, or deck. She starts the same way both times, and the nature of the task decides whether cloud work begins.